**Making `git clone` work through the self-hosted Agent Proxy**

Cloning over HTTPS requires the `POST` method, so adding a git host's domain is not enough on its own for a runner behind Claude Code's self-hosted Agent Proxy (public beta). This applies to runners without Anthropic-managed git: every git host they clone from must be allowed in the Claude Tag bundle covering their sessions. The reason for the extra step is the default on new domain entries, **Read-only**. Change the entry's methods to permit `POST`, and add nothing beyond what sessions require.